**Is the JFrog plugin for Claude Code a community project, or does JFrog actually make it?**

JFrog makes it. The JFrog plugin is the company's official plugin for Claude Code, and it is listed in the Claude plugin marketplace with JFrog named as the maker. Its purpose, as the listing puts it, is to connect Claude Code to JFrog "to manage, secure, and govern your software supply chain." The listing adds a second aim, which is to give agents the context they need to build secure, compliant software. The connection is to your organization's JFrog Platform.